Before a review with a longtime client, a financial planner remembers that the two of them once talked about paying for a grandchild's schooling, but he recalls neither the date nor the exact words. The Jump connector, listed in the Claude marketplace, covers this kind of lookup in his Jump data. With it, Claude can list and search meetings by date or keyword, which helps when he remembers a month or a term. When he remembers only the topic, Claude can run semantic search, meaning search by meaning, across meeting and document content. Once the meeting turns up, Claude can retrieve transcript snippets and AI-generated summaries from it. Claude can also look up contacts and meeting participants, so he can check who attended.